Suppose an agent running in Claude Managed Agents is partway through reorganizing a code repository, and then its turn ends and the session sits idle. That pairing is exactly what happens after a safety classifier declines: the turn is over, and the session is in the idle state. The name for this outcome is a refusal. To confirm it, read `stop_reason.type` and `stop_details.type` on the `session.status_idle` event, since a value of `refusal` in either field marks the turn as refused.